Whenever Jamal has to refuse a customer at his music shop, his emails run long, apologise repeatedly and bury the answer near the bottom.

Anthropic's Small Business plugin shows a different shape in the refund-denial example of its ticket-deflector skill. According to that example, the draft does three things. It says no early and plainly. It gives the reason once, without apologising for the policy twice. It ends on the thing the customer can actually do next.

The sample reply, written to a made-up customer with a failing stand mixer, opens with one line of sympathy and then says: "Straight answer on the refund: our returns window is 60 days, so I can't refund the mixer." It explains the two-year manufacturer warranty, which the business claims on her behalf at no cost, and closes by asking for a short video of the noise so the claim can be opened that day.